A mining company opens and closes exploration sites, each with its own Slack workspace. Its engineer sketches a lifecycle tool with two buttons, one to register a site's workspace for Claude and one to delete it when drilling ends.

Only the first button can be built on the Claude Tag API, a beta for Claude Enterprise organizations only, and it works indirectly. A workspace is set up, meaning that Claude Tag holds a settings record for it, when an owner connects it. A workspace that the organization owns but that isn't set up yet gets its record in either of two ways:

* Claude is used in it for the first time.
* The organization sends its first Set Up Slack Channel request for a channel in it.

No other endpoint sets up a workspace, so the register button should set up one channel. The delete button has nothing to call, because no endpoint removes a workspace.